**Planning guide: putting a Claude agent in front of a team in Notion**

Notion's External Agents feature, built on Anthropic's Claude Managed Agents, lets teams use Claude natively in their workspace. Notion product manager Eric Liu told Anthropic that "the benefit of bringing in Claude is people trust the intelligence of the model and the experience." A team adopting such an agent can work through three decisions drawn from his description of the product.

**1. Decide where people enter the workflow.** Liu raised the case of 20 or 30 people sharing one task board and asked how to make sure the right person is brought in at the right point. He said that solving the automated workflow goes hand in hand with solving permissions and collaboration, so these are best planned together.

**2. Decide what each person may do.** Notion has different access permissions for an agent. Among them:

- A person who only needs to converse with the agent can be limited to chatting with it.
- A person who starts work can be allowed to trigger it.
- A person responsible for the agent itself can be allowed to edit it.

**3. Decide which skills the agent should have.** Skills describe how an agent carries out a kind of work. Notion runs a marketplace of skills that a team can look through. A team with its own way of working has another route, since Notion lets users bring in their own skills for their own Claude agent.